**From similarity scores to the chunk Claude receives**

A user asks, "I'm curious about the company. In particular, what did the software engineering dept do this year?" Compared with the embedded query, one stored chunk scores a cosine similarity of 0.983 and the other scores 0.398, on a scale from -1 to 1 where higher means more similar. The lower score belongs to the Medical Research text. The higher score belongs to the Software Engineering text, so that chunk is what the Claude Academy RAG (retrieval-augmented generation) example, from the course on Claude with Google Cloud's Vertex AI, supplies to Claude as context.